**Using today's spreadsheet as the foundation**

The statistics an organization has already collected are enough for a first look at its programs. Uploading them lets patterns emerge, such as which programs lead in satisfaction or how enrollment changes from quarter to quarter. Those first findings then serve as a foundation for further charts and analysis. This start-with-what-you-have approach is how an organization can take its first step into visualizing program data with Claude.